**Q: I've shipped a few Electron apps, and my understanding is that Zoom's Electron wrapper sits over the native Meeting SDK and bridges to it through Node addons. Have I got that correct?**

That matches what the `zoom-meeting-sdk-electron` skill says. The skill, which ships in the partner-built Zoom plugin in Anthropic's knowledge-work-plugins repository, states: "Electron wrapper is built on top of native Meeting SDK with Node addon bridges."

For the architecture, the skill describes a service/controller/event model in Electron. It covers that model in its SDK Architecture Pattern document, `concepts/sdk-architecture-pattern.md`, which is the second item in its "Start Here" list. Dependency and build expectations are handled separately, in `examples/setup-guide.md`.